A moving-company quote bot has a chart of calls per day that shows double what the developer expects. He built it by counting every trace row named `anthropic.messages.create`, with both SDK tracing and API tracing turned on.

No request was sent twice. The bot relies on the Messages tool runner, a helper in the Anthropic SDK that runs his tools and returns their results to Claude. In an OpenTelemetry trace, each request from the tool runner is recorded as two spans (a span is one step in a trace), and they share that name. The outer one is a CLIENT span emitted by the SDK in his application. Nested inside it is a SERVER span emitted by the Claude API. To count each request once, the chart should keep only the CLIENT spans or only the SERVER spans.